Connect token is the name of the credential that a tunnel client uses to connect to a Claude Enterprise MCP tunnel and receive the tunnel's requests. An Owner (Owner or Primary Owner) gives it a lifetime of 90, 180, or 365 days. Its upkeep takes two steps: the Owner creates a new connect token in claude.ai, and you replace the old token in your deployment with it. Requests fail if the token expires.